**Sending the same long text with every request**

Some apps repeat a large block of text in every call to Claude. A store's help assistant, for instance, may include its whole returns policy, roughly 3,000 tokens, alongside each short customer question. A person doing that job would keep the policy open rather than fetch a fresh copy per customer. The Claude API offers a similar shortcut: repeated text can be stored and read back, which speeds up processing and bills those tokens at a fraction of the usual rate. The feature that does this is called prompt caching.